**I pay for Claude Pro through the App Store. Does that block me from bringing my chats to my company's organization?**

No. Apple App Store subscribers to Pro, Max, or Ultra can still move chats and projects into a Team or Enterprise organization, using differently named options. If you're invited to a Team, choose "Bring my work to [your organization]" when you join. Otherwise, open Claude on the web or in Claude Desktop, go to Settings > Account in your organization account, and select "Move to [your organization]."

"Start fresh," the option that closes your personal account without moving anything, isn't offered until your App Store plan has ended. You also need to cancel the subscription yourself in your Apple ID settings.